Aisha is writing her own turn loop for a wine merchant's assistant and asks which pieces should be built once at startup, which once per shopper message, and which on every call to the model.

The Messages API runtime in Anthropic's commerce-agents repository answers with three frequencies, in each role's `runtime-messages-api` `orchestrator.py`. `ShoppingAgent.__init__` and `MerchantAgent.__init__` build the static system text and `_tools` once per process. `stream_turn` appends the context message, which holds per-request material such as the cart and time, once per turn. `stream_turn` also calls `build_request_messages` per model call, which places the rolling cache mark on the outgoing request.

The commerce-prompt-caching skill lists rebuilding the static text or the tool list inside the turn, instead of in the constructor, among the things that break a cache hit.